Sending an ADF document to Confluence as a nested JSON object is the wrong shape: the write needs a JSON-encoded string. Reads work the same way, so parsing the API response once leaves the document still encoded and a second parse is needed, for example with jq's `fromjson`. Anthropic's confluence-api skill (claude-tag-plugins) gives this warning for the `atlas_doc_format` body format.

```
jq '.body.atlas_doc_format.value | fromjson'
```